**How an MCP client decides whether its cached result is still usable**

To tell a fresh cached response from a stale one, a Model Context Protocol (MCP) client notes its own clock at the moment the response arrives and adds the number of milliseconds that the server supplied. Until that moment passes, the copy SHOULD count as fresh. From then on it is stale, and the next time the result is needed the client SHOULD fetch it again. SEP-2549 (created 2026-04-09, status Final, a historical record of the design) names the arrival time `t_received` and the duration `ttlMs`, giving the test `now < t_received + ttlMs`.